Monthly batches are the plan for a ferry company's chat export: everything employees started in claude.ai within a date window, in a stable order. The developer needs to know which timestamp to bound and how the pages line up.

The Compliance API chat list for Claude Enterprise organizations, `GET /v1/compliance/apps/chats`, sorts ascending by the `order_by` field, so the oldest chats come first. The default field is `created_at`, and ties are broken by `id`. In an organization-wide query (no `user_ids[]`), time bounds have to match the sort key. A window on start dates therefore uses `created_at.*` bounds, such as `created_at.gte`, with `order_by=created_at`. A window on last activity uses `updated_at.*` bounds with `order_by=updated_at`.

Each response includes `has_more`, `first_id` and `last_id`. The two cursors are opaque values bound to the sort key. Passing `last_id` as `after_id` fetches the next, newer page.